A food bank's volunteer developer inherits two vaults, and both hold a login for the same donations MCP server. One is an older stored token. The other is a newer secretless entry for the stock-counting agent. He wonders whether the newer kind gets special priority.

It doesn't get its own rules. The newer entry is a `wag` credential, a workload authorization grant in Claude Managed Agents (beta, available by request) that lets an agent call an MCP server under its own identity. When another credential matches the same server, a `wag` credential follows the same rules as other MCP credentials. That holds for duplicates within one vault, covered by the rules for adding a credential, and for matches in several vaults, covered by the rules for referencing vaults at session creation.

A session uses one credential for each server URL, so he can reference only the vault he wants used.